**The requested Claude model said no: what covers this case?**

An application asks Claude Opus 5 for a response and the model declines. The application still wants a reply for its user, and one way to get it is to have a different model take the request, such as Claude Opus 4.8, the permitted fallback model for Claude Opus 5. The decline is a refusal, and handing the request to another model is a fallback. Claude Platform groups the two under the name refusals and fallback.